Grace has just finished debugging a payment form with Claude Code and wants to start on an unrelated image uploader. Her habit is to keep going in the same long conversation, because she is afraid that wiping it would destroy notes she may need tomorrow.

The `/clear` command gives her an empty context window without that loss. Claude Code starts a fresh session and saves the one she was in.

```text
/clear
```

There are two ways back to the payment discussion. She can run `/resume` and choose the saved session. Or, provided she is still in the same Claude Code process, she can open the rewind menu and use its previous-session entry. That second route is limited to the process in which she cleared, so after quitting and restarting Claude Code, Grace uses `/resume`.